# Config, Input and ToolUseBlock types for browser actions

Browser toolset actions in the Claude beta Messages API are described by object types whose names follow the action's name. Three kinds appear: input types, tool use blocks and config override objects.

An **input type** describes what the action does. `BetaBrowserLeftClickInput` belongs to `left_click`, which performs a left-click either on an element identified by reference or at a coordinate in the viewport. `BetaBrowserListTabsInput` belongs to `list_tabs`, which produces a list of every open tab with its tab_id, title and URL.

A **tool use block** wraps an input as a tool call. `BetaBrowserLeftClickToolUseBlock` is one example, and the blocks for `left_click_drag`, `left_mouse_down` and `left_mouse_up` share its layout:

- `type` is `"tool_use"`.
- `id` is a string matching the pattern `^[a-zA-Z0-9_-]+$`.
- `input` is the input type for that particular action.
- `name` equals the action's name, such as `"left_click"` or `"left_mouse_up"`.
- `toolset_name` is `"browser"`.

Across those four actions, `type` and `toolset_name` hold the same values, while `name` and the type of `input` change.

A **config object** holds the config overrides for one action. The API defines these per action, including the following:

| Action | Config override object |
|---|---|
| `left_click_drag` | `BetaBrowserLeftClickDragConfig` |
| `left_mouse_down` | `BetaBrowserLeftMouseDownConfig` |
| `left_mouse_up` | `BetaBrowserLeftMouseUpConfig` |
| `list_tabs` | `BetaBrowserListTabsConfig` |